**The MCP advancement process**

The advancement process of the Model Context Protocol (MCP) project moves a person into a contributor ladder role in five steps:

1. The nominee or a sponsor opens an issue with the nomination template in the specification repository (github.com/modelcontextprotocol/modelcontextprotocol), linking the contributions that meet the role's requirements.
2. Sponsors confirm their support in the thread.
3. A 7-day community comment period runs.
4. The approving body decides and records the outcome in the thread.
5. Access is provisioned through the access repository (github.com/modelcontextprotocol/access), and the new role-holder completes onboarding.